**What wording gets Sonnet 5.5 to actually use the search tool I gave it?**

If your product provides a search tool, put this in the system prompt:

```text
Use the search tool to check specifics that may have changed since your training, such as what is allowed, required, or charged, even when you feel confident. For researched work such as a report or a comparison, gather current sources rather than writing from your training knowledge.
```

It addresses a habit of Claude Sonnet 5.5 in chat and knowledge-work tasks, where the model sometimes relies on training knowledge although the details have changed. Before adding the text, remove any existing language that discourages tool use, for example "minimize tool calls." Research and support products have the most to gain.